Serving MCP statelessly from Express takes a short sequence of steps. JSON bodies are parsed with `app.use(express.json())`, and a handler is attached with `app.post("/mcp", ...)`. Inside it, `new StreamableHTTPServerTransport({ sessionIdGenerator: undefined })` creates a sessionless transport, `res.on("close", () => transport.close())` cleans it up, and `await server.connect(transport)` followed by `await transport.handleRequest(req, res, req.body)` processes the call. The port is `process.env.PORT ?? 3000`. Anthropic's mcp-server-dev plugin uses this layout in the TypeScript scaffold of its `build-mcp-server` skill.